An IT administrator looks after several organizations within one group of companies. His manager has asked for an overview of the Cowork work that ran in the cloud, and he wants to know which call will give him that inventory and how far it reaches.

Anthropic's Compliance API has a listing endpoint for this:

```
GET /v1/compliance/apps/sessions/remote
```

It lists remote sessions, meaning Cowork sessions that run in Anthropic-managed cloud environments. The reach of the listing depends on the key used for the request: it covers the organizations that the key may read. For an overview that spans all of his organizations, the administrator needs a key that may read each of them. The response describes each session with metadata, and the conversation content is retrieved through a separate messages endpoint.